**When an MCP server's tools are added, modified or unavailable**

Servers gain new functionality, modify existing tools, and sometimes have tools that are temporarily unavailable. Under Model Context Protocol (MCP) version 2026-07-28, a server reports such a change to a subscribed client over the stream that the client opened with `subscriptions/listen`, once the subscription has been acknowledged. For subscription 4 the message below is what arrives, and its method is `notifications/tools/list_changed`:

```json
{"jsonrpc": "2.0", "method": "notifications/tools/list_changed", "params": {"_meta": {"io.modelcontextprotocol/subscriptionId": 4}}}
```